Choosing among many available Skills, Claude needs answers to two questions about each one: what does it do, and when should it be used? A statement of capability answers only the first, so an author pairs it with the triggers or contexts that call for the Skill. Both answers go into a single place, the `description` field of the Agent Skill's `SKILL.md` frontmatter. That field is pre-loaded at startup along with the Skill's name, before Claude opens the rest of the file.